Teams in 180+ countries, working in healthcare, legal and financial fields, are said to trust one of the plugins in the Claude marketplace. That figure comes from the plugin's own listing, which also says the product takes care of compliant document transmission with no fax machine involved. The listing in question belongs to Fax.Plus, which brings cloud-based fax to Claude.